**Admin API keys and tenant usage keys for Claude for Government usage data**

An admin API key created in the Claude for Government organization admin portal reads Analytics API data (token usage and estimated cost, in beta) for its own organization and no other. Covering several organizations this way requires a separate key in each one. A tenant usage key, which a tenant administrator creates, reads usage across organizations, with two limits: the figures come by whole UTC days, and they don't include members.